**Reviewing Ruby Managed Agents code: is that underscore after `send` a typo?**

A reviewer who sees an underscore hanging off the word `send` in Ruby code for Claude Managed Agents might be tempted to delete it. It should stay. Ruby has its own `Kernel#send`, and the Anthropic SDK keeps clear of that method by giving its send method a different name. The correct call is spelled `send_(`, and that spelling is the one to use across all Managed Agents code written in Ruby.